**Q: My MCP server puts custom keys in a tool's `_meta`, but they never reach my TypeScript Agent SDK app. Is there a flag I need to switch on, maybe `mcp_tool_ui_meta_v1`?**

Enabling that isn't your job, and it wouldn't expose those keys. The `_meta` on each `tools` entry of `McpServerStatus` (Agent SDK v0.3.280 or later) contains only two things from the `_meta` your server declared: the `ui` object and the `ui/resourceUri` string, an older top-level spelling of `ui.resourceUri`. Claude Code withholds every other `_meta` key.

As for `mcp_tool_ui_meta_v1`, it is a capability that you read. Claude Code sends `_meta` only when the `capabilities` array of the `system` message with subtype `init` lists it. You don't turn it on yourself.